**Q: With sessionless MCP, who keeps track of which basket a call refers to, and how can that go wrong?**

The model does. With implicit session state, the MCP server tracked the identifier. Under SEP-2567 (created 2026-03-11), which removes sessions from the Model Context Protocol, the server mints an explicit ID and the model is responsible for threading it, for example `basket_abc123`, through every relevant call:

```
create_basket()
add_item(basket_id, ...)
```

Here `create_basket()` returns the `basket_id` that `add_item` takes. The proposal names two failure modes. The model may hallucinate a slightly wrong ID, or the ID may fall out of context when the conversation is compacted, meaning summarized so that part of it is discarded.